**We'd like uploads to Claude's Files API to vanish after six months, and maybe extend a few later on. Doable with a TTL?**

Neither part fits the built-in expiration. The setting is `expires_in_seconds`, a form field you include in the upload request, and it accepts an integer from 3,600 seconds (1 hour) through 7,776,000 seconds (90 days). Six months is beyond that ceiling. Extending isn't possible either, because expiration is fixed once at upload and cannot be changed later. For a longer lifetime, upload without the field so the file has no expiration, then remove it yourself with `DELETE /v1/files/{file_id}` when the six months are up.